Raj has just taken over logistics at a small electronics distributor, and the previous manager left few notes. He needs to learn which carriers the company is set up with and which card pays for postage, and his boss has asked for a report.

The EasyPost plugin for Claude lists tools that touch these account questions. Among them are `carrier_metadata`, `list_carrier_accounts`, `list_payment_methods`, `list_luma_rulesets`, `create_report`, and `create_scan_form`. The plugin's marketplace listing says users can confirm live carriers and see how their account is set up from inside the conversation. After connecting the company's EasyPost account, Raj can ask Claude which carriers are live and which payment methods are on file, rather than hunting for the answers elsewhere.